`agentforce-d360-analyze`, one of the skills in the Agentforce ADLC plugin on the Claude marketplace, provides a Data Cloud 360° view of a single Agentforce session. It is meant to trigger when a user asks to trace, inspect, summarize or describe a specific session and identifies it by session id. One accepted form of that id is the Agent Session UUID.